**A fresh session ran a shell command after our sandbox migration to `v1beta1`. Good enough to call it verified?**

That's half the test. For self-hosted Claude Managed Agents on GKE, a new session and an older session both need to run a command. If either one fails, read the log of the dispatcher, the component that gives each session its sandbox pod:

```bash
kubectl -n cma logs deployment/cma-dispatcher
```

Leave any maintenance exclusion in place until two conditions hold: both sessions work, and neither of the migration's two version checks shows `v1alpha1`. A passing new session alone doesn't meet that bar, so try one of your older sessions next.